# Claude Console Map: Where Workspace Tasks Happen and Who Is Blocked

Several workspace tasks on Claude Platform belong to a specific page of the Claude Console. A workspace is a division of an organization with its own member roles.

## Service accounts page
Address: `platform.claude.com/keys/service-accounts`

Choose **Add to workspace**, found in an account's menu and on the account's own page, to place a service account in a workspace. Filter the list by workspace to see which accounts it holds. The Workspace Admin role manages settings and members, but it is not sufficient here without the organization developer or admin role.

## Rate limits page
Address: `platform.claude.com/spending/rate-limits`

Admins come here to cap how much of the organization's limits Claude Code may take. Claude Code usage is rate-limited separately and runs in its own Claude Code workspace, apart from other API workloads.

## Files page
Address: `platform.claude.com/files`

A Workspace Limited Developer cannot download or delete files on this page.

## Claude Managed Agents tasks
The same role cannot open or start sessions, open memory stores, or manage deployments in the Console.

Both sets of Workspace Limited Developer limits exist only in the Console interface. They do not apply to the API and are not a security control. The role still creates and manages API keys and uses the API, as a Workspace Developer does.

## A task with no Console page
Keys for the Claude Code workspace cannot be created manually from the Console. Anthropic creates that workspace when the first member signs in to Claude Code with a Console account, and each member who signs in is added and receives a per-user key minted there.